Someone using a product built on the Claude API has nothing to act on until text starts to arrive, and application code has nothing to act on until text or a tool call starts. The wait up to that first usable moment, whichever of the two forms it takes, has its own measure separate from the start of the response. Its name is time to first visible output.